**Q: I want a usage bar and a "resets at" label in my agent dashboard. Can the Python Agent SDK supply those numbers, and is usage a 0–100 percentage?**

It can, but usage is a fraction. In the Python Agent SDK (`claude-agent-sdk`), a `RateLimitEvent` carries a `RateLimitInfo` object whose `utilization` is the fraction of the rate limit consumed, from 0.0 to 1.0. Its `resets_at` is the Unix timestamp when the rate limit window resets. Both fields are optional and default to `None`, so check them before use:

```python
def show(info):
    if info.utilization is not None:
        print(f"{info.utilization * 100:.0f}% used")
    if info.resets_at is not None:
        print("Resets at Unix time", info.resets_at)
```

For anything the dataclass doesn't model, read `info.raw`, the full raw dict from the CLI.